A school office runs one PC with one operating system login for three clerks, and the business manager asks what they can see of each other's work with Claude. Claude for M365 splits its on-device data two ways. Conversations, memory notes, and the Outlook writing style guide are scoped to the individual user.

Uploaded skills, connector registrations, crash-detection records, and conversation parts that earlier add-in versions moved out of Claude's working context belong to the storage location, so anyone reaching the same store shares them. A connector registration holding organization and account IDs is the exception; it is used only while that account is signed in to that organization. This sharing matters only where people share one operating system account, so the fix is an account for each clerk.